`getLiveTranscriptionClient()` returns the Zoom Video SDK for Web object that controls live transcription. It has two calls for this job, `startLiveTranscription()` and `stopLiveTranscription()`. The captions are delivered separately: the Zoom plugin's reference shows them arriving on the main client as `caption-message` events, each payload carrying a `displayName` and the caption `text`.

```javascript
const transcriptionClient = client.getLiveTranscriptionClient();

await transcriptionClient.startLiveTranscription();

client.on('caption-message', (payload) => {
  console.log(`${payload.displayName}: ${payload.text}`);
});

await transcriptionClient.stopLiveTranscription();
```